To identify an MCP server that Claude Code should block, you write one object per entry and give it a single key: `serverName` for its name, `serverCommand` for its command, or `serverUrl` for its URL. Two keys in one object is not a valid shape. The objects go into an array, and leaving that array empty blocks nothing, just as leaving the setting out does by default. The array is the value of `deniedMcpServers`:

```json
{ "deniedMcpServers": [ { "serverName": "filesystem" } ] }
```